**The `package` value of an `npm` plugin source**

In a Claude Code marketplace entry (the listing for one plugin in a plugin catalog), the `package` value of an `npm` source tells Claude Code what to fetch. It accepts a registry package written as `name` or `name@version`, or a link to a tarball file. It does not accept a git reference such as `github:acme/formatter`. When the plugin's code is kept in a git repository, the entry needs a `github`, `url`, or `git-subdir` source in place of `npm`.